**Is `drop_block` the permanent fix for Claude's history-editing 400?**

*I set `prefix_mismatch_behavior: "drop_block"` on our Claude Opus 5.6 agent and the errors stopped. Can I close the ticket?*

Keep it open until the harness is fixed. The harness is your code that assembles each request, and the "bound to a different conversation" 400 showed that it changes history after thinking blocks are produced. Both recovery options, stripping thinking blocks by hand and sending `"drop_block"` under the beta `thinking-binding-controls-2026-08-01`, get a request through while leaving that behavior in place. The lasting repair is to stop the edits. Look for code that alters the system prompt between turns, changes the tool list mid-conversation, or rewrites earlier messages, because those three changes are what the check detects.